# Code review: a files and skills helper in Rust

This review covers a helper written with the Anthropic Rust SDK (`anthropic-sdk-rust`). Each argument is a params struct built elsewhere, and the comments state what the author meant each line to do.

```rust
// A: store a file
client.files().upload(upload_params).await
// B: read the file's contents back
client.files().retrieve_metadata(metadata_params).await
// C: remove one version of a skill
client.skills().delete(skill_delete_params).await
```

**Line A is correct.** `upload(FileUploadParams)` sends `POST /v1/files` and returns `FileMetadata`. If the helper grows, the same accessor has `list(FileListParams)` for `GET /v1/files`, returning `Page<FileMetadata>`, and `delete(FileDeleteParams)` for `DELETE /v1/files/{file_id}`, returning `DeletedFile`.

**Line B calls the wrong method.** `retrieve_metadata(FileRetrieveMetadataParams)` sends `GET /v1/files/{file_id}` and returns `FileMetadata`. Contents come from `download(FileDownloadParams)`, which sends `GET /v1/files/{file_id}/content` and returns a `ByteStream`.

**Line C targets the wrong resource.** `client.skills().delete(SkillDeleteParams)` sends `DELETE /v1/skills/{skill_id}` and returns `DeletedSkill`, so it addresses the skill and names no version. That accessor's other methods are `create` and `retrieve`, which return `Skill`, and `list`, which returns `Page<Skill>`. Versions belong to `client.skills().versions()`, where `delete(VersionDeleteParams)` sends `DELETE /v1/skills/{skill_id}/versions/{version}` and returns `DeletedSkillVersion`. The versions accessor also has `create(VersionCreateParams)` and `retrieve(VersionRetrieveParams)`, both returning `SkillVersion`, and `list(VersionListParams)`, returning `Page<SkillVersion>`.

Requested replacements:

```rust
client.files().download(download_params).await                 // ByteStream
client.skills().versions().delete(version_delete_params).await // DeletedSkillVersion
```